**Two inputs that prove Anthropic signed a token**

An app can trust the claims in a Sign in with Claude (beta) ID token only after confirming that Anthropic signed that JWT. A JWT library does the verification once it has two things. One is a single permitted algorithm: RS256 for an app that was switched to it, and ES256 otherwise. Accepting every algorithm that the discovery document lists is the mistake to avoid. The other is the set of Anthropic's public keys, whose location the discovery document gives as `jwks_uri`.